The Claude Sonnet 3.5 models received a deprecation notice from Anthropic on August 13, 2025. It named two model IDs, `claude-3-5-sonnet-20240620` and `claude-3-5-sonnet-20241022`, and scheduled both for retirement on October 28, 2025. The notice recommended that developers migrate to Claude Sonnet 4.5, whose model ID is `claude-sonnet-4-5-20250929`, for improved performance and capabilities.